**One approval for a publish and a file edit**

Claude can combine an edit to an artifact's file with the publish of that artifact, so that a single approval in Claude Code covers both. An artifact here means the live web page that a session publishes to claude.ai. After you approve, the page goes out first, and the change reaches your file afterward. You can recognize this combined step by a line in the publish prompt along the lines of `Also makes 1 edit to that file on disk.`